**I'm starting a brand-new MCP server this week. An older tutorial told me to send my logs to the client through the protocol. Is that still the right approach?**

That advice is out of date. Model Context Protocol (MCP) Logging, the feature that lets servers send log messages to clients, was deprecated in protocol version `2026-07-28`, and new implementations SHOULD NOT adopt it. The specification names two replacements: write logs to `stderr` for stdio transports, or use OpenTelemetry for structured observability. Those are also the migration targets for servers that already use MCP Logging, which SHOULD move to one of them. For a new project, pick `stderr` or OpenTelemetry from the start.